**The `tool_use` content block**

A `tool_use` block is the part of a Claude API response in which Claude requests a tool call. It carries an `id`, the tool's `name` and the `input` for it, for example the name `calculator` and the input `{'expression': '1984135 * 9343116'}`. The Python Claude Cookbook recipe "Using a calculator tool with Claude" (April 3, 2024) searches `message.content` by block type, since a text block can come before the tool call.

```python
tool_use = next(block for block in message.content if block.type == "tool_use")
tool_name = tool_use.name
tool_input = tool_use.input
```